Five to eight deals at the same time, plus meetings with two to three new potential clients each day, is the workload that Anthropic's customer case study reports for every banker at OffDeal, an AI-native investment bank. The case study says this pace is supported by fast preparation of materials and quick generation of analysis. That work is done by Archie, the agent OffDeal built on the Claude Agent SDK.